# Troubleshooting: Code Review seems to ignore REVIEW.md

**Symptom.** You added or edited `REVIEW.md`, the file of review-only instructions for Claude Code's Code Review service, and a review on your pull request doesn't follow it.

## Cause 1: the edit isn't merged

Code Review has two places to get `REVIEW.md`: the pull request's base branch and the repository's default branch. The changes inside the pull request are never a place it reads from, so an edit made in the pull request under review has no effect on that review.

**Fix.** Merge the `REVIEW.md` change before you expect different review behavior.

## Cause 2: only the root file applies

Rules in the root file show up, but a file such as `services/billing/REVIEW.md` or an included `review-security.md` doesn't. This matches a repository whose default branch isn't protected and whose base branch carries no protection rule, classic or ruleset. In that setup the review reads just the root `REVIEW.md` from the default branch, and an `@review-security.md` line stays as plain text, or is left out if the pull request changes that file.

**Fix.** Protect the default branch with a classic branch protection rule or a ruleset.

## Cause 3: nothing from REVIEW.md applies

Code Review reads no copy at all when it can't confirm how the branches are protected. A specific case to look for is a default branch with no protection while the pull request's base branch has only a classic rule. Adding a classic rule to such a base branch leaves the review with less than it had before, since even the root file goes unread.

**Fix.** Protect the default branch, or protect the base branch with a ruleset.